**Context and documents that live elsewhere**

**Context**, on a Cowork project's page, lists documents that a thread made or changed and that live elsewhere, such as a Google Doc. When a thread creates or changes such a document, you also get a card with a link to it. This applies if your organization deploys Claude Desktop with its own model provider and has turned on the project coordinator.